**Why a coordinator's other agents jumped to their latest versions**

Say a coordinator lists three agents, and only one should move to a new version. The developer resends all three, as required because the update replaces the list, but names a version only for the changed agent. The other two now run their latest versions. In the beta of Claude Managed Agents on Amazon Bedrock, that is how an unversioned entry behaves. Keeping each other entry's `version` field, written `Version` in C# and Go, prevents the move.